**Timeline: the typical 5-day month-end close**

Anthropic's finance plugin, published in the knowledge-work-plugins GitHub repository, includes a close-management skill with a typical 5-day close calendar. Its days are labeled T+1 to T+5, and T+1 is the first business day after month-end. The skill assists with close workflows but gives no financial advice, so qualified financial professionals should review the work.

**T+1.** Staff accountants and payroll handle the first postings. These are cash entries, payroll, accounts payable (AP) accruals, depreciation, prepaid amortization and intercompany posting.

**T+2.** Responsibility moves to the revenue accountant, AP/AR and treasury. They complete revenue recognition, the remaining accruals and foreign exchange (FX) revaluation, along with the subledger reconciliations for accounts receivable (AR), AP and fixed assets (FA).

**T+3.** The accounting team and consolidation take over. Their day covers balance sheet reconciliations, intercompany reconciliation, eliminations, the preliminary trial balance and preliminary flux, which is a first pass at variance analysis.

**T+4.** Tax, the controller and FP&A (financial planning and analysis) are responsible. The tax provision and the equity roll-forward fall on this day, as do the draft financial statements, detailed flux analysis and management review.

**T+5.** The last day belongs to the controller, FP&A and finance leadership. Final adjustments are posted, and the team reaches hard close, the point at which the financial statements are finalized. The period is locked, the reporting package is distributed, the forecast is updated and the retrospective is held.